**True or false: four statements about Claude's text editor tool**

The text editor tool, `str_replace_based_edit_tool`, lets Claude view and modify text files through the Messages API while your application carries out the operations. Judge each statement before reading the answer.

**1. "I can write my own input schema for the tool to rename its parameters."**
False. Other tools need an input schema from the developer, but this one is schema-less. Its schema is built into Claude's model and can't be changed.

**2. "Every response in an editing conversation contains a tool call."**
False. In Anthropic's example of fixing a syntax error, `claude-opus-5-6` first calls `view` on `primes.py`, then calls `str_replace` to correct the faulty line. Its last response has `stop_reason: "end_turn"` and holds nothing but text explaining the change.

**3. "My Python code has to pick the tool calls out of the response."**
True. Iterate over `response.content`, act on the blocks of type `tool_use`, and package each outcome as a `tool_result` for Claude:

```python
for content in response.content:
    if content.type == "tool_use":
        result = handle_editor_tool(content)
        tool_result = {
            "type": "tool_result",
            "tool_use_id": content.id,
            "content": result,
        }
```

`handle_editor_tool` is a function you write, which runs the requested command.

**4. "Because Anthropic defines the tool, security is handled for me."**
False. The tool has access to your local filesystem, and protecting it falls to your implementation. Four measures belong there: checking file paths so that directory traversal (escaping the intended folder) is blocked, taking backups before changes, handling errors gracefully, and enforcing permissions checks.